An IT generalist at a publishing house wants one tunnel to reach two internal servers. Out of habit she writes them in the proxy's YAML file as dashed list items, and the proxy exits with `cannot unmarshal !!seq into map[string]string`.

The shape is wrong. In the config for Anthropic's mcp-proxy, the routing container of an MCP tunnel, `routes` is a flat map from subdomain to upstream URL and not a list. Each key is a subdomain, and each value is the address of the MCP server that receives its traffic. Multiple routes are allowed, so both of her servers fit in `config/mcp-proxy.yaml`:

```yaml
routes:
  echo: http://hello-mcp:9000
  wiki: http://wiki-mcp.internal:8080
```

Both entries are examples from the `/create-docker-mcp-tunnel` command in the mcp-tunnels plugin. The proxy does not hot-reload this file, so she follows the edit with `docker compose restart mcp-proxy`.